The `eager_input_streaming` flag, when set to `true` on a Claude API tool definition, removes input buffering for that one tool. Three things follow on a streamed response: input fragments are sent as Claude generates them, the first one arrives immediately, and the fragments are longer. The cost is validation. Because the API no longer validates the parameter, the client has to cope with invalid JSON. One exception exists: on Claude Opus 5.6 and Claude Sonnet 5.6, a tool that also sets `strict: true` is still checked.